Sofia manages customer support for a meal-kit company, and the ticket history lives in Elasticsearch. She wants to ask a question of that data, but she knows neither the field names nor which version of the software the company runs.

The elasticsearch-esql skill in the Elastic plugin for Claude writes and runs ES|QL queries. ES|QL stands for Elasticsearch Query Language. The skill does three things. It discovers the schema, which addresses the field names Sofia does not know. It chooses commands that the cluster version supports, which addresses her uncertainty about the version. It executes the queries through the elastic CLI, the command-line tool. The skill ships with the other skills and the two MCP servers of the Elastic plugin, which is listed in the Claude plugin marketplace on claude.com.